**I'm new to Claude Managed Agents and noticed a "memory store" data source in Anthropic's Terraform provider. What is a memory store, and how does an agent get at what's inside?**

The Anthropic Terraform provider's documentation for `anthropic_beta_memory_store` defines a `memory_store` as a named container for agent memories. Each store is scoped to a workspace. An agent reaches a store through a session: you attach the store to the session via `resources[]`, and that mounts it as a directory. The agent can both read from and write to that directory, so the store is more than reference material handed to the agent. The Terraform data source's own job is to retrieve an existing store by its `memstore_...` ID.